**`options.plugins` in the TypeScript Agent SDK**

In the TypeScript Claude Agent SDK, `query()` comes from `@anthropic-ai/claude-agent-sdk` and takes a `prompt` and an `options` object. The `plugins` array inside `options` lists the Claude Code plugins to load from local directories. The messages that `query()` produces are read with `for await`, and inside the loop the plugins' commands, agents and other features are available.

```typescript
import { query } from "@anthropic-ai/claude-agent-sdk";

for await (const message of query({
  prompt: "Hello",
  options: {
    plugins: [
      { type: "local", path: "./my-plugin" },
      { type: "local", path: "/absolute/path/to/another-plugin" }
    ]
  }
})) {
  // Plugin commands, agents, and other features are now available
}
```